# Dependency Drift in Zoom Meeting SDK Apps Built on Electron

The Zoom plugin is a partner-built Claude plugin for planning, building and debugging Zoom integrations, kept in the GitHub repository anthropics/knowledge-work-plugins. Its Meeting SDK skill includes Electron troubleshooting material, and one page there, titled "Version Drift", opens with a warning: "Electron SDK integrations are sensitive to dependency drift." Drift here means that the components an integration depends on move away from the versions it was tested with.

## Where drift comes from

The guide calls the causes of this movement drift vectors, and it lists four of them:

- **Electron runtime upgrades**, in which the Electron version under the app changes.
- **Node ABI changes**, in which Node's application binary interface changes.
- **Native addon compiler toolchain changes**, in which the tools that compile native addons change.
- **Meeting SDK wrapper package updates**, in which the package that wraps the Zoom Meeting SDK changes.

Only the last of these names the Meeting SDK itself. The other three concern Electron, Node and the compiler toolchain.

## Fixing a known-good baseline

The first two items of the guide's control strategy deal with versions. A team is advised to pin the Electron and SDK versions that it has tested, which means fixing the project to those specific versions. It is also advised to keep a compatibility matrix, a table of which versions work together, in the project's own docs. The pin holds the tested combination in place, and the matrix keeps a written record of compatibility alongside the project.